**Q: I'm debugging our collector and calling the Claude API's telemetry destination test in a tight loop. Some calls come back as 429. What pacing does it want?**

Leave 10 seconds between tests of the same destination. The call in question, part of the Claude API's beta Telemetry Destinations endpoints, sends one test span to a registered OpenTelemetry destination:

```
POST /v1/organizations/telemetry_destinations/{destination_id}/test
```

A test request that arrives sooner than 10 seconds after the previous test of that destination may be answered with status 429. The wait is stated for tests of one destination, so a debugging loop aimed at a single collector should pause 10 seconds between calls.